**My agent opens a second tab to check a pricing page. Does it need a separate switch call before that tab is in front?**

No, opening the tab already activates it. In Claude's browser use tool (`browser_toolset_20260801`, which runs against a browser your application operates), `new_tab` opens a tab and makes it the active one in the same call, so implement it that way in your executor. `switch_tab` is the other call that moves the active marker: it requires a `tab_id` and activates that tab, which is how the agent gets back to the page it started on. Two more members complete the tab set. `list_tabs` reports which tabs exist, and `close_tab` closes one.